Does the agent lack knowledge of a domain, or does it lack a capability that a third party offers? The answer decides which field to fill in the Claude Managed Agents beta. Domain-specific context, delivered with progressive disclosure, comes from Skills, so it goes in `skills`. A standardized capability from a third party comes from an MCP server, which is listed in the agent's `mcp_servers`.